**Storage destination: assigned per workspace, then permanent**

A storage destination is the Claude Console entry for a Google Cloud Storage bucket used as customer-owned storage under Enterprise Frontier Safeguards (EFS, in beta). The Admin API calls Anthropic's record of the bucket an External Storage. Passing the setup test or activation doesn't link it to any workspace. Assign it to each one, either on the Data retention page or with `POST /v1/organizations/workspaces/{workspace_id}`. After the first successful save, create or attach, the record can't be deleted and no other Anthropic organization can use the bucket for customer-owned storage. Verify beforehand that your Console organization, key or token is the intended one.